**Dedup question: can I add every Managed Agents event ID to a Set on first sight and ignore unprocessed events?**

Not quite. The `track` function in Anthropic's TypeScript reference loop for Claude Managed Agents is more selective:

```typescript
if (!("id" in event) || seen.has(event.id)) return;
if (event.processed_at) {
  seen.add(event.id);
} else if (event.type === "user.tool_confirmation") {
  return;
}
```

Events without an `id`, and events whose ID is already in `seen`, return early. An ID goes into `seen` only once `processed_at` is set. Unprocessed events aren't ignored as a group: only `user.tool_confirmation`, the allow-or-deny answer to a tool call, is skipped, since at that point it is merely queued and the server can still drop it. Other unprocessed events continue to the normal handling.